Jonas maintains deployment tooling for a bicycle retailer. His job's token has the right subject, but the rule he expected still does not apply, and he assumed that meeting one condition was enough.

It is not. In the `anthropic_federation_rules` data source of the Anthropic Terraform provider (public beta), each federation rule has a `match` attribute holding the conditions that the verified JWT (JSON Web Token) must satisfy for the rule to apply. It has four fields: `audience`, `claims`, `condition` and `subject_prefix`. All populated matcher fields must pass, so a correct subject does not help if a populated `claims` map or `condition` fails. Printing the whole attribute shows him every condition:

```hcl
data "anthropic_federation_rules" "all" {}

output "match_conditions" {
  value = { for r in data.anthropic_federation_rules.all.items :
    r.id => r.match }
}
```